**Our self-hosted Agent Proxy has a Google service account that sessions call through. Fine to let it deploy code in the project where the proxy lives?**

Don't allow that. When sessions' calls use the proxy's Google Cloud identity, that identity must not be able to deploy code in any project that has the proxy, its service account, its secrets, a runner, or the orchestrator.

A parallel limit covers identities. The proxy's identity must not run code or commands as itself, as the orchestrator, or as any identity with access to the proxy's secrets or to a proxy, runner, or orchestrator disk. Impersonating any of those identities is ruled out as well. Within these limits, grant only what the sessions' calls need.